A broken link burns an ad's whole budget on nothing, and the business owner carries legal responsibility for the ad's wording. Hence the link must work and lead where the ad promises, statements about prices, guarantees, response times and licenses must be true, and nothing may appear that the owner never claimed, such as a made-up guarantee, discount or credential. These are the three pre-publication checks that the Change Playbook in the ad-manager skill of Anthropic's small-business plugin demands for every new ad.